**Can vault secrets live in our own secrets system instead of the database of a self-hosted Claude Managed Agents server?**

They can. The secret manager option, which only self-hosted Claude Managed Agents offers, stores the secrets of vault credentials in your own secret manager in place of the server's database. It's optional.

Note the scope: the option covers the secrets of new vault credentials. Plan for cleanup too. If deletion in the secret manager fails, an archive or delete request still succeeds, so you need to check the server's log for a failed removal with the credential's ID and delete that secret yourself.